**`exp` and `iat` as a pre-flight check for AKS federation**

`exp` and `iat` are the claims in a decoded Microsoft Entra token whose difference shows whether an Anthropic federation issuer will accept the token's lifetime. For an issuer that the Claude Console's **Microsoft Entra** tile created, the limit is 7,500 seconds. When an Azure Kubernetes Service (AKS) pod's token exceeds it, raise `max_jwt_lifetime_seconds` on the **Issuers** tab of the Workload identity page. Until then, exchanges fail with an opaque `401` `authentication_error` whose message is `Authentication failed`. Raising the value has a price: a leaked Entra token remains exchangeable for longer.